Dark patterns are one of the FTC enforcement trends named in the Privacy Currency Watch, a reference file in Anthropic's privacy-legal plugin that was last verified on 2026-05-10. Under that heading, the file describes the Federal Trade Commission's pattern of treating confusing consent flows as deceptive. It advises verifying the FTC's current enforcement posture on the point.